"Group access…" is the menu item for setting a group's installation preference for an organization plugin on Claude Enterprise plans.

1. In Organization settings > Plugins & skills, click the "Inventory" tab.
2. Click the menu button at the end of the plugin's row.
3. Click "Group access…".
4. Click "Add groups" next to Install targeting.
5. Select the group and choose a preference.

The picker lists manually created groups and SCIM-provisioned groups from the identity provider, and both work the same way.